**Owner on a Claude Team plan. A teammate says she requested a connector. Where does that land?**

It shows up in two places in **Organization settings**:

- Under **Connectors** (claude.ai/admin-settings/connectors), a section called **Requested by your team** appears above the connector list.
- Under **Notifications**, the **Requests** tab lists each requested connector.

Both places offer the same two choices, so use whichever you reach first: enable the connector for your organization, or dismiss the request. These requests come from Team members who lack permission to enable connectors and select **Request** in the Connectors Directory. Your teammate sees the outcome the next time she opens the directory.